# Service account workspace membership in the Compliance API activity feed

The Claude Compliance API lists an organization's recorded events through `GET /v1/compliance/activities`. Each entry in the response's `data` array is an activity, and its `type` determines which additional fields it holds. Three activity types describe how a service account relates to a workspace over time.

| Activity type | What happened |
|---|---|
| `platform_service_account_workspace_member_added` | The service account became a member of a workspace. |
| `platform_service_account_workspace_member_updated` | The role of that membership was changed. |
| `platform_service_account_workspace_member_removed` | The service account was taken out of the workspace. |

All three identify the membership with the same pair of strings, `service_account_id` and `workspace_id`. Grouping activities by that pair yields the history of one account in one workspace.

Role information appears differently in each type. The added activity has a `workspace_role` field that names the role granted on joining, such as `workspace_developer`. That field is optional and may be null, so an added activity does not always reveal the starting role.

The updated activity reports changes through an optional array called `updates`. Every object in the array has three members: `type` names the membership field that changed and is either `"workspace_role"` or `"unspecified"`, `previous_value` is a string holding the value before the change, and `current_value` is a string holding the value after it.

The removed activity defines no role field. Beyond the two IDs, it has the members that the other two types also carry: `actor` and the optional `type`, `id`, `created_at`, `organization_id` and `organization_uuid`.